**Does counting tokens skip the conversation check?**

It does not. Suppose an application trims an old tool result from a Claude Fable 5.1 conversation and then asks the Claude API how many tokens the request holds. Under preserved thinking, later thinking blocks are bound to the untrimmed history, so they no longer match. With `prefix_mismatch_behavior` set to `"drop_block"`, the reply is a 200 whose total omits those blocks. Set to `"error"`, it is the 400 that `/v1/messages` would give, possibly with a diagnosis header that Anthropic has not published. The endpoint applying this check is `/v1/messages/count_tokens`.